Network rules and package lists have no role in a self-hosted environment for Claude Managed Agents (beta). The two settings that carry them, `networking` and `packages`, are not applicable there, so a team defining such an environment leaves both out. What remains is a single field, and the entire `config` value is the bare object `{"type": "self_hosted"}`, matching an environment whose `type` is `"self_hosted"`.